A release manager pastes a one-line command from the team wiki into her shell. It defines a subagent with inline JSON, yet Claude Code complains about a file she never mentioned:

```text
Error: --agents file not found: <path>
```

The message means no file exists at the path Claude Code tried. The surprise comes from how `--agents` is interpreted: a value that doesn't begin with `{` and isn't valid JSON is read as a path. Inline JSON that the shell mangled on its way to `claude` can therefore fail as a missing file.

She checks the quoting so that the JSON object arrives intact, then runs the command again. Someone who really did intend a file, which `--agents` accepts with `--print` since v2.1.281, should check the path instead.